# Worked Example: A Minimal Zoom Video SDK Join on Windows

The Zoom plugin's Windows Video SDK troubleshooting guide gives a small program that joins a session and waits for `onSessionJoin()`. It begins with its headers, the namespace macro and a delegate, the class whose methods receive SDK callbacks.

```cpp
#include <windows.h>
#include <iostream>
#include "zoom_video_sdk_api.h"
#include "zoom_video_sdk_interface.h"
#include "zoom_video_sdk_delegate_interface.h"

USING_ZOOM_VIDEO_SDK_NAMESPACE

bool g_joined = false;

class TestDelegate : public IZoomVideoSDKDelegate {
public:
    void onSessionJoin() override {
        std::cout << "*** onSessionJoin fired! ***" << std::endl;
        g_joined = true;
    }
    void onError(ZoomVideoSDKErrors err, int detail) override {
        std::cout << "*** onError: " << err << " ***" << std::endl;
    }
    // ... implement all other methods as empty
};
```

Only two overrides do any work here, and the remaining methods of `IZoomVideoSDKDelegate` are implemented as empty. Leaving out a pure virtual method causes a compile error, whereas a wrong signature means that the callback is not called.

Inside `main()`, the program sets the domain, registers the delegate and fills the session context, whose `token` is a JWT. The `addListener` call must precede `joinSession()`.

```cpp
IZoomVideoSDK* sdk = CreateZoomVideoSDKObj();
ZoomVideoSDKInitParams params;
params.domain = L"https://zoom.us";
sdk->initialize(params);
sdk->addListener(new TestDelegate());

ZoomVideoSDKSessionContext ctx;
ctx.sessionName = L"test";
ctx.userName = L"Bot";
ctx.token = L"your-jwt";
ctx.audioOption.connect = false;
sdk->joinSession(ctx);

while (!g_joined) {
    MSG msg;
    while (PeekMessage(&msg, NULL, 0, 0, PM_REMOVE)) {
        TranslateMessage(&msg);
        DispatchMessage(&msg);
    }
    Sleep(10);
}
```

The wait at the end can finish because it processes Windows messages on every pass. Replacing it with `while (!g_joined) { Sleep(100); }` gives a program that waits forever. That version handles no messages, so `onSessionJoin()` never fires and `g_joined` is never set to true.